**Q: Claude API web search tool: what fields per hit? I want a source list with dates.**

After a successful search, the `web_search_tool_result` block's `content` holds a list of `web_search_result` objects. Each one has four data fields: `url` is the address of the source page, `title` is that page's title, `page_age` says when the site was last updated, and `encrypted_content` is encrypted content that you must return in multi-turn conversations.

```json
{
  "type": "web_search_result",
  "url": "https://en.wikipedia.org/wiki/Claude_Shannon",
  "title": "Claude Shannon - Wikipedia",
  "encrypted_content": "EqgfCioIARgBIiQ3YTAwMjY1Mi1mZjM5LTQ1NGUtODgxNC1kNjNjNTk1ZWI3Y...",
  "page_age": "April 30, 2025"
}
```

Build your list from `title`, `url` and `page_age`, and label the date as a last update.